**Q: To get Claude working with a data provider, don't we have to export the data and upload a copy first?**

A: Not with an MCP Connector. MCP Connectors give Claude access to a specific data source over the Model Context Protocol (MCP), an open standard that lets Claude query the provider's system directly rather than work from an uploaded copy. Anthropic, in its guide "Claude for the financial industry", says this direct querying is important for firms with strict data-residency or entitlement requirements.